**Does telling a Claude agent in Notion "nice job" actually do anything?**

Notion product manager Eric Liu says this kind of feedback has an effect. Speaking with Anthropic about Notion's agents built on Claude Managed Agents, he explained that every time you say "this is a great prototype" or "this is a great PDF," that feeds into the agent's skills, which are about how it does the work. His claim about the result is that "the quality keeps improving without someone manually updating the knowledge base." Lessons from merged pull requests and completed tasks go back into the skills as well, he said.